**System prompts and `<examples>` for pre-tool text**

System prompts and `<examples>` placed in prompts are two ways to guide the text that Claude writes before it calls a tool through the Messages API. They influence both the style and the content of that text. A system prompt might ask for one short sentence naming the action, and `<examples>` might show sample sentences in the desired tone. This guidance concerns unforced calls, with `tool_choice` at `auto`. Under forced tool use on a model such as Claude Opus 5, no explanation is written first, even on request.